**Code review: a Python summarizer for Claude Compliance API activities**

The submitted function prints a line for each record in `data` from `GET /v1/compliance/activities`.

```python
def summarize(a):
    print(a["created_at"], a["workspace_id"])
    if a["type"] == "platform_api_key_created":
        print(a["api_key_id"], a["principal_id"])
    elif a["type"] == "platform_api_key_updated":
        change = a["updates"][0]
        print(change["current_value"])
    elif a["type"] == "platform_billing_upgraded_to_prepaid":
        print("prepaid")
```

**Common fields.** Platform activities carry an `actor` (APIActor, UserActor, UnauthenticatedUserActor or one of 9 more types), while `id`, `created_at`, `organization_id` and `organization_uuid` are optional. Read them with `.get()`. The optional top-level `workspace_id` belongs to agent and agent-session activities such as `platform_agent_updated`, and none of the three types handled here lists it.

**Created keys.** On `platform_api_key_created`, `api_key_id` is the tagged ID of the new key, but `principal_id`, `principal_type` and `scope` are optional. Both principal fields are absent when the key is not linked to an identity, so `a["principal_id"]` raises an error for such keys. For identity-linked keys, print `principal_type` too ("user", "service_account" or "unspecified"), next to an ID like "user_01HX..." or "svac_01HX...".

**Updated keys.** The `updates` array of `platform_api_key_updated` is optional, and index 0 ignores any further entries. Loop over it and show which field changed: "name", "status", "workspace" or "unspecified".

```python
for change in a.get("updates") or []:
    print(a["api_key_id"], change["type"],
          change["previous_value"], change["current_value"])
```

**Billing.** `platform_billing_upgraded_to_prepaid` marks the upgrade of the organization's API billing to the prepaid plan. The summary drops `previous_billing_type`, the billing type before the upgrade (for example "api_evaluation"), and should print it.